**Comparison: legacy ZDR and Enterprise Frontier Safeguards**

Zero data retention (ZDR) means that neither Anthropic nor a cloud provider retains an enterprise's data. Enterprise Frontier Safeguards (EFS), Anthropic's offering for business customers, remains compatible with ZDR and, by Anthropic's description, provides state-of-the-art detection of sophisticated misuse. The table sets the safeguard that protects legacy ZDR customers beside the one that EFS provides.

| | Legacy ZDR | EFS |
|---|---|---|
| Safeguard | Claude's classifiers | Automated safety monitoring, a second defensive layer alongside the classifiers |
| What is examined | Individual requests, in real time | Many requests together |
| What it looks for | Whether a request might cause harm | Patterns of misuse |

The difference matters, according to Anthropic, because sophisticated attacks generally span multiple queries. Any one of those queries might seem harmless when read alone.

EFS makes the wider view possible without Anthropic storing customer data. The customer brings its own storage for inputs and outputs, and the monitoring system analyzes data that sits entirely on infrastructure under the customer's control. Once inputs and outputs have been written to that storage, they are deleted promptly on the provider side, so neither Anthropic nor the cloud provider holds a copy. The customer sets its own access policies, configures its own audit logging and encrypts safety data with its own keys.